**Forty downloads in a row: one script or forty turns?**

*Asked by a backend engineer:* My Claude API agent fetches forty reports and merges them, with no thinking needed between fetches. Another flow follows links, deciding each hop from the last page. What helps?

*Expert:* The first flow fits programmatic tool calling. Claude writes one script that makes all the tool calls, and the model isn't sampled again until the script finishes, so the forty fetches stop costing a model call each. The link-following flow gains little, because every call depends on reading the previous result. The feature also carries a fixed overhead, which means a job of just a few small calls gains little as well.